A consultant serves two clients who both want their own encryption keys: a toy retailer building on Claude Platform, and a shipyard whose engineering assistant runs on Claude Platform on AWS. She hopes one Python script will cover both.

The script fits only the retailer. The three-call Admin API procedure for a customer-managed encryption key (CMEK) applies to Claude Platform. In the Python SDK the calls are `client.organization.external_keys.create()`, then `client.organization.external_keys.validate()`, then `client.organization.workspaces.update()` with `external_key_id` to attach the key, a step that can't be undone.

Organizations on Claude Enterprise, Claude Platform on AWS, or Claude Models on Google Cloud (Anthropic managed) follow the CMEK setup steps for their own platform. The shipyard falls in that group. The retailer can still use the Admin API with a key held in AWS KMS, Google Cloud KMS or Azure Key Vault.